**On Google Cloud, I assumed Cloud Audit Logs would show every change to our Agent Skills. Is that enough?**

It covers part of the picture. For Claude Models on Google Cloud (Anthropic managed), you audit Skills API requests by enabling Data Access logs in Cloud Audit Logs. Those logs can miss actions that people take in the Claude Console.

To cover Console actions, also turn on the Compliance API for your organization and read its Activity Feed, which records when Skills and Skill versions are created or deleted. Enable it ahead of time, because operations performed while the Compliance API is off aren't recorded and can't be recovered. In practice you use Data Access logs for API requests and the Activity Feed for Console changes.